The `usage` attribute of a Messages API response reports the token statistics for that call, covering input tokens and output tokens. For a Claude ticket classifier, it is the raw material for cost per classification: read it after each request and calculate the cost from the counts. Anthropic's Python evaluation example, which runs on Claude Haiku 5.5, stores the value and returns it with the other results.

```python
message = client.messages.create(
    model="claude-haiku-5-5",
    max_tokens=2048,
    output_config={"effort": "low"},
    messages=[{"role": "user", "content": classification_prompt}],
)
usage = message.usage
```